**Trying to rewind code in VS Code, got "A message is still queued". Now what?**

Stop Claude first. Then read the rest of the message and follow it, because the text after that opening phrase carries the next step.

Claude Code in VS Code can show either of two messages when you rewind code:

- `A message is still queued`
- `A /clear is still queued`

The first says a message is still waiting, and the second says the same about a `/clear` command. Both are handled identically and in this order: stop Claude, and then do what the remainder of the message tells you.